A warehouse-reporting tool shows the banner "You hit the limit you set for our app" whenever a billed request is refused for spending reasons. One customer replies that they never set such a limit.

The banner claims more than the tool can know. With Linked billing, the beta Claude Platform OAuth feature that bills Claude API requests to a customer's Claude organization, the error `linked_organization_spend_limit_reached` has three possible causes: the app's spend cap (the monthly US dollar limit on what this app can bill the customer), the organization's **Monthly spend limit** on all of its usage, or a lack of credit that can pay. The error doesn't identify the cause. The app also can't see the customer's cap or how much of it has been used. A better banner asks the customer to check all three: the cap for the app, the organization's Monthly spend limit, and their credit.